**Briefing: Anthropic's Claude Code, Level 2 workshop**

"Claude Code, Level 2: From One Change to Whole Projects" is a virtual workshop from Anthropic that runs for 90 minutes and is offered on multiple dates. Its tagline is "Delegate the project, not the task." Attendance costs nothing, but following along requires a paid Claude plan, and any paid plan qualifies.

*How it differs from Level 1.* The Claude Code, Level 1 workshop takes a single ticket as far as a reviewed pull request. Level 2 widens the unit of work: each participant hands Claude Code a whole project of their own. Claude Code experts are on the call to answer questions and unblock people who get stuck.

*Audience.* Anthropic built the session for technical individual contributors and leaders, a range that runs from engineers and data scientists to engineering managers, directors and CTOs. They may work in engineering, IT and infrastructure, data, AI or product. Attendees should either have finished Level 1 or already use Claude Code hands-on. They should also have had early wins with Claude Code and be ready to give it entire projects.

*Stated outcomes.* Anthropic says attendees leave with four things:

1. Their own project specced, with its first piece built, tested and in a reviewed pull request.
2. A REVIEW.md file and automated code review on every pull request.
3. A scheduled run that has work waiting each morning.
4. The next project to hand off, along with one measure to track for 30 days.